An IT generalist at an architecture studio supports Windows, Mac and Ubuntu machines on a network cut off from `downloads.claude.ai`, and needs the right Claude Desktop offline installer for each. Every supported platform and architecture has a fixed download URL that serves the current offline installer:

- Windows x64, `.msix`: `https://claude.ai/api/desktop/win32/x64/offline/latest/redirect`
- Windows Arm, `.msix`: `https://claude.ai/api/desktop/win32/arm64/offline/latest/redirect`
- macOS Apple silicon, `.dmg`: `https://claude.ai/api/desktop/darwin/arm64/offline/latest/redirect`
- macOS Intel, `.dmg`: `https://claude.ai/api/desktop/darwin/x64/offline/latest/redirect`
- Ubuntu x64, `.deb`, beta: `https://claude.ai/api/desktop/linux/x64/offline/latest/redirect`
- Ubuntu Arm, `.deb`, beta: `https://claude.ai/api/desktop/linux/arm64/offline/latest/redirect`

She downloads them from a connected machine. For the Linux packages, she also downloads and checks the signature.